Transcripts from Claude Tag refer to a Slack channel by its agent ID. Use that ID to tell which ones belong to a channel you plan to remove with Terraform, and export those you must keep before the `terraform apply` that destroys the `anthropic_beta_claude_tag_slack_channel` resource. That apply permanently deletes the channel's settings, sessions, memory, and other Claude Tag data. The resource is part of Anthropic's Terraform provider and calls the Claude Tag API, in beta and restricted to Claude Enterprise organizations.